Beatriz is a Core Maintainer of the Model Context Protocol (MCP) project, part of its project-wide technical leadership. She has just started a company, and she expects to miss votes and technical discussions for a long while. Her plan is to say nothing and see how it goes.

MCP's inactivity rules ask for the opposite: Core Maintainers should say early when their availability drops. There is also a review. After 6 months without participation in governance or technical decisions, Lead Maintainers, who hold the founding role, review the Core Maintainer and may move them to emeritus status. An emeritus role-holder keeps recognition in `MAINTAINERS.md` and release notes and holds no duties or privileges. The move is at the Lead Maintainers' discretion and does not follow automatically. Beatriz should announce her reduced availability now.